**Glossary: terms that describe the status of interleaved thinking**

**Interleaved thinking.** Reasoning that Claude does between tool calls. Once a tool returns, Claude can consider the result before it calls another tool or answers. The Messages API has it on by default as part of adaptive thinking.

**Beta header.** A header through which Claude Platform exposes experimental features and new model capabilities ahead of their arrival in the standard API.

**`interleaved-thinking-2025-05-14`.** The beta header for interleaved thinking. The Messages API requires it for two models, Claude Haiku 4.5 and Claude Opus 4.5. The header is not enough alone: these models interleave only when extended thinking is in use as well.

**Extended thinking.** A deprecated form of thinking. With it, interleaved thinking needs a beta, and it is the only mode in which Claude Haiku 4.5 and Claude Opus 4.5 think between tool calls.

**Zero data retention (ZDR).** One of two data handling items for which interleaved thinking has a stated status. The feature is eligible, with the exception that restrictions apply to Covered Models.

**HIPAA readiness.** The second data handling item. Interleaved thinking is eligible for it.

**`/v1/messages`.** The applicable endpoint for both data handling statuses. ZDR eligibility and HIPAA eligibility for interleaved thinking are each stated for this endpoint.

**Covered Models.** The group of models to which restrictions apply under ZDR. The caveat is attached to the ZDR status of interleaved thinking, while the HIPAA status is simply Eligible.